**I locked my agent down with `dontAsk` and an allow list of `Read`, `Glob` and `Grep`. It just ran a Bash command. How did that get through?**

In the Claude Agent SDK, `permissionMode: "dontAsk"` denies calls that would otherwise prompt. Calls that need no approval in `default` mode never prompt, so they run whether or not they appear in `allowedTools`. That group includes read-only Bash commands, tools like `Agent` that don't ask before running, and file reads inside your working directories.

To hide a built-in tool from Claude completely, add its bare name to `disallowedTools`:

```typescript
const options = {
  allowedTools: ["Read", "Glob", "Grep"],
  disallowedTools: ["Bash"],
  permissionMode: "dontAsk" as const
};
```